A developer who wants to keep agents, skills, environments, memory stores and deployments defined as code can do so from the Anthropic CLI, whose executable is `ant`. The command for this job is `ant apply`. The 1.30.0 release of 2026-09-03 introduced it, so that version or a later one is the starting point for handling those five resource types this way.